# Troubleshooting: Claude Repeats Something From My Prompt's Examples

**Applies to:** prompts on Claude Platform that contain examples, meaning pairs of a sample message and the reply you want for it.

## Symptoms

- Drafted emails to tenants end with "Sent from my phone," as the property manager's four sample replies all do.
- A reply to a coffee review offers a brewing tip that the customer never requested.
- A delighted customer receives an apology.

## Cause

Whatever your examples share is something Claude can pick up. That is the reason examples work: uniformly short samples lead to short replies. It also means an accidental pattern, like a brewing tip closing every sample, can turn up in replies where it doesn't belong.

## Fixes

**For stray sign-offs, tips and similar repeats,** read all the sample replies together rather than one at a time. Look for anything that recurs by accident, and delete what you don't want reproduced.

**For misplaced apologies,** look at the sample messages. If each one is a complaint, Claude might apologize even to someone who is happy. Replace some with other kinds of message that Claude will really receive, for instance a compliment and a question alongside a complaint.

## Confirm the fix

Run the edited prompt several times, always on a message that doesn't appear in the examples. Check each reply for the right format and tone. Then check that it contains nothing made up and no other details lifted from the samples.